**I'm new to the Claude Agent SDK. How do I control whether the main agent waits for a subagent or carries on without it?**

There are two controls, one for each direction. To have Claude wait, ask in your prompt, such as "run the test-runner agent and wait for it". To keep a particular agent in the background, set `background` to `true` in its `AgentDefinition`, which runs it as a non-blocking background task when invoked:

```typescript
const agents = {
  "test-coverage": {
    description: "Analyzes test coverage.",
    prompt: "You analyze test coverage.",
    background: true
  }
};
```

With neither control in use, a spawned subagent runs in the background by default, and Claude waits when its next action needs the report.